**The `read:compliance_org_data` scope and its exceptions**

On a Compliance Access Key, the credential for the Claude Compliance API, `read:compliance_org_data` is the required scope for the organization directory and settings endpoints. Three kinds of endpoint fall outside it: users, user preferences (a beta endpoint available only for Claude Enterprise organizations), and group members. Each of those requires `read:compliance_user_data` instead, so the organization scope alone does not open them.